The cowork-plugin-customizer skill is part of the cowork-plugin-management plugin in Anthropic's knowledge-work-plugins repository on GitHub. It customizes a Claude Code plugin for a specific organization's tools and workflows. The skill covers two situations: setting up a generic plugin template for the first time, and tweaking and refining a plugin that has already been configured. Its description lists requests such as "customize plugin", "set up plugin" and "tweak plugin" as cases for using it.